**Reference card: Anthropic SDK client names for Claude on Google Cloud**

No separate family of SDKs is needed for Google Cloud, because both Claude offerings there use the Anthropic SDK for your language. The client that you construct is what differs. Claude Models on Google Cloud (Anthropic managed), where Anthropic operates the Claude API, uses `AnthropicGoogleCloud`. Claude Models on Google Cloud (Google managed), where Google operates Claude models in Google Cloud's Agent Platform, uses `AnthropicVertex`. Five languages spell these clients in their own way:

| Language | Anthropic managed | Google managed |
| --- | --- | --- |
| C# | `AnthropicGoogleCloudClient` | `AnthropicVertexClient` |
| Go | `googlecloud.NewClient()` | `vertex.WithGoogleAuth()` |
| Java | `GoogleCloudBackend` | `VertexBackend` |
| PHP | `Anthropic\GoogleCloud\Client` | `Anthropic\Vertex\Client` |
| Ruby | `Anthropic::GoogleCloudClient` | `Anthropic::VertexClient` |

**The naming trap.** `GoogleCloud` in a client name does not mean that Google manages the offering. It marks the Anthropic managed offering in every SDK, while `Vertex` marks the Google managed one.

**Searching a repository.** Go uses both words in all lowercase, so a case-insensitive search covers every language:

```bash
grep -rniE "googlecloud|vertex" .
```

Read each match to confirm that it is an Anthropic SDK client.

**Credentials behind the client.** Whichever client you choose, the offering uses Google Cloud credentials, including Application Default Credentials. Access is granted per offering through IAM (Identity and Access Management) roles. A Ruby program built on `Anthropic::VertexClient` depends on Agent Platform IAM roles. One built on `Anthropic::GoogleCloudClient` depends on the roles of the Anthropic managed offering, which are `roles/claude.admin`, `roles/claude.user` and `roles/claude.viewer`.